A developer setting up his own workstation tries to save writing a script. For the company launcher value in Claude Code, he enters a path beginning with `$HOME` and chains a setup command to it with a semicolon.

Neither shortcut works, because the value of `CLAUDE_CODE_PROCESS_WRAPPER` (v2.1.208 or later, ignored on Windows) or `processWrapper` (v2.1.210 or later) is an argument list and not a shell command. Claude Code performs no variable expansion and no globbing on it. An unquoted operator such as `;`, `|`, `&`, or `$(` is rejected as a configuration error instead of being reinterpreted, and Claude Code refuses to start the affected process and reports the reason.

He should put the setup steps inside the launcher script, end it with `exec "$@"`, and set the value to its absolute path, like `/opt/corp/launcher`.